A scheduled task in Claude Cowork runs work on a recurring timetable. Create one by asking Claude or by opening Scheduled in the sidebar. An example request, using a custom skill named /campaign-brief: "Set up a scheduled task for weekdays at 9 am: check Campaigns for new strategy-notes files and run /campaign-brief on each one, writing the brief and kickoff deck to a subfolder named for the campaign." If the task uses a folder on your computer, keep the computer on and awake with the Claude desktop app open.